**Following one non-beta request through the Claude API Java SDK, stage by stage**

A call to `client.messages()` passes through a few stages in application code, and each stage brings in its own classes. Nearly all of them share one package.

**Describing the request.** The request type is `MessageCreateParams`, and `Model` is the SDK's type for models. Both are in `com.anthropic.models.messages`.

**Filling in content.** Content blocks on the request side are represented by parameter types whose names end in `Param`: `TextBlockParam`, `ContentBlockParam`, `ToolUseBlockParam` and `ToolResultBlockParam`. The same non-beta package holds all four.

**Adding optional features.** `CacheControlEphemeral`, which marks a block as cached, is also a non-beta type, and so are the classes whose names begin with `StructuredMessage`. Using them is no reason to switch to `client.beta().messages()`.

**Reading the reply.** The response type is `Message`, with `StopReason` beside it, again in `com.anthropic.models.messages`.

**Handling failure.** Here the prefix finally changes. The SDK's typed exceptions are gathered in `com.anthropic.errors`, which includes `RateLimitException`, `NotFoundException` and `AnthropicServiceException`.

```java
import com.anthropic.models.messages.MessageCreateParams;   // request
import com.anthropic.models.messages.Model;
import com.anthropic.models.messages.TextBlockParam;        // content
import com.anthropic.models.messages.ContentBlockParam;
import com.anthropic.models.messages.CacheControlEphemeral; // caching
import com.anthropic.models.messages.Message;               // response
import com.anthropic.models.messages.StopReason;
import com.anthropic.errors.RateLimitException;             // failure
```

One caution applies to the first line: `com.anthropic.models.beta.messages` has a `MessageCreateParams` too, and that one belongs with `client.beta().messages()`.